When development could take weeks, months or quarters, teams needed ways to force alignment, and PRDs, estimation rituals and product security reviews served that purpose. Those practices belong to a software development lifecycle (SDLC) built on two premises: that writing code costs the most time and money, and that a person carries out every step. The claim that the first premise no longer holds appears under the heading "Code is no longer the bottleneck" in Anthropic's AI-native SDLC playbook, written by Louis Claxton.